Four layers make up a Zoom Meeting SDK integration in Unreal, according to the partner-built Zoom plugin for Claude. Signatures and tokens belong to a backend service. The baseline for native behavior comes from the core Meeting SDK layer. Adapting methods for Blueprint/C++ is the job of the Unreal wrapper layer, and the C++ code and Blueprint graphs sit in the Unreal game/app layer. This model appears in `partner-built/zoom-plugin/skills/meeting-sdk/unreal/concepts/architecture.md`, the Unreal Architecture page of the plugin's Meeting SDK skill in the anthropics/knowledge-work-plugins repository on GitHub.